After rule code in the `anthropic-java-detekt-rules` module is edited, the recorded violations need to be regenerated. The Anthropic SDK for Java keeps those violations in detekt baseline files matching `config/detekt/baseline-*.xml`, which list pre-existing findings left for a later fix. To rebuild these files in the anthropics/anthropic-sdk-java repository, a contributor runs the script `./scripts/detekt-baseline`:

```bash
./scripts/detekt-baseline
```